**Choosing an action on an MCP server page in Claude Code**

Selecting an action for an MCP server in Claude Code is done by moving with the arrow keys and pressing Enter, because the actions carry no numbers unless screen reader mode is on. The page looks the same whether the server is local, remote or an agent server, and Back is the final menu entry. These changes to `/mcp` dated from Claude Code 2.1.327 (November 17, 2026).